An HTTP request delivering a Claude Managed Agents (beta) webhook gives a Java handler a body and a set of headers. The body is passed on untouched, without re-serializing it. The headers, held as a `Map<String, List<String>>`, get wrapped in `com.anthropic.core.http.Headers`. Both then go into the Anthropic Java SDK's `com.anthropic.core.UnwrapWebhookParams`, the argument of `client.beta().webhooks().unwrap(...)`.

```java
var headers = Headers.builder().putAll(requestHeaders).build();

var webhookEvent = client.beta().webhooks().unwrap(UnwrapWebhookParams.builder()
    .body(rawBody) // as received
    .headers(headers)
    .build());
```